**Q: I'm new to HR and my manager asked me to run an offer through the claude-for-legal hiring-review skill. What is it actually going to check?**

At the top level, the hiring-review skill in Anthropic's employment-legal plugin tells Claude to check four things. The first is jurisdiction, meaning where the person will work. The second is classification, which is whether the role is exempt or non-exempt. Third come restrictive covenants, such as non-competes and non-solicits. The fourth is background check compliance.

Claude is also told to flag anything that hits the jurisdiction-specific escalation table. The plugin builds that table during its first-run setup, `/employment-legal:cold-start-interview`. Whatever comes back is a draft for a lawyer to review and verify.